**Coordinate validation in `handle_zoom()`**

`handle_zoom()`, the Python function that executes zoom calls in the Claude Cookbook zoom tool, first clamps Claude's pixel coordinates to the bounds of the image Claude viewed, whose size is `view_size`. After clamping, it checks that the rectangle still has width and height. If `x1 >= x2` or `y1 >= y2`, no exception is raised. The function returns a single text block describing the error as the tool result.

```python
view_w, view_h = view_size
x1, x2 = max(0, min(x1, view_w)), max(0, min(x2, view_w))
y1, y2 = max(0, min(y1, view_h)), max(0, min(y2, view_h))
if x1 >= x2 or y1 >= y2:
    return [
        {
            "type": "text",
            "text": "Error: invalid region (need x1 < x2 and y1 < y2, within the image)",
        }
    ]
```